**Q: I started dropping everything marked `replayed: true` from my stream handler to avoid duplicates, and now my saved text blocks are missing their beginnings. What did I break?**

You filtered in the wrong place. With Resumable Messages, the Claude API beta (`resumption-2026-10-08`) that continues a paused turn with a resumption token, the stream of a resuming request sends the incomplete block again from its start. That repeated output carries `replayed: true`.

The display and the stored block need different treatment. In what the user sees, skip output that you already showed. For the block itself, use every delta (each incremental piece of streamed output), replayed ones included. Because the resumed stream restarts the block, you never join a part from the paused request to a part from the resuming one.